DeepResearch Bench II scores that Anthropic reports for Claude models are not comparable with the benchmark's leaderboard. One difference in method is the grader. Anthropic had Claude Opus 4.6 act as judge under the benchmark's rubric protocol, while the original benchmark uses a different judge. There is also a stated caveat: a judge model made by Anthropic may favor the house style.